**Customer's own key: optional, separate, and forward-looking**

The customer's own encryption key is an add-on when you set up a customer-held bucket for Enterprise Frontier Safeguards (EFS) on Claude Platform. The key steps are optional, so you can skip them. If you do register one, keep two limits in mind. It is a different key from the bucket's key, and its protection covers only data written after it takes effect. During the beta, talk to your Anthropic account team before registering it.